An email from a software supplier reaches a small brewery's developer with an Anthropic organization ID and a request to host an S3 bucket for the supplier's Claude-based stock assistant. For Enterprise Frontier Safeguards (EFS) on Claude Platform, a customer in this position splits the work with the company that issued the ID.

Before applying the Terraform file, the brewery sends the supplier its AWS account ID, the bucket name and the AWS region. It uses that same name for `bucket_name`, and reports back once the apply is done.

The supplier has the brewery's user profile ID (passed as `user_profile_id` on every apply unless written into the copy), registers the bucket and presses "Test setup". Wherever instructions point to the Claude Console or Anthropic, the brewery asks the supplier. A supplier applying the file itself passes the customer's `user_profile_id` likewise.